**Self-test: predict what the Anthropic Ruby SDK does**

In each question, `anthropic` is an `Anthropic::Client` from the Anthropic Ruby SDK for the Claude API.

**1. What is `Anthropic::MessageCreateParams::ServiceTier::AUTO` at runtime?**
It is the symbol `:auto`. The `service_tier` parameter of `anthropic.messages.create` takes either spelling. The constant keeps its tagged type, which Sorbet's `T.reveal_type` reports as `T.all(Anthropic::MessageCreateParams::ServiceTier, Symbol)`.

**2. Two API calls return the same values in two separate response objects, `a` and `b`. What is `a == b`?**
It is true. Parameter and response objects compare structurally, by the values they hold.

**3. A client is built with `Anthropic::Client.new(timeout: 20)`. A stream delivers data steadily for 20 seconds and has more to send. What happens?**
The stream ends. `timeout` is measured in seconds, and once set it also cuts off any stream that runs longer. The same holds when it is set for a single call, as in `request_options: {timeout: 5}`.

**4. An upload passes a raw `IO` descriptor as its file, and the attempt fails. Does the SDK try again?**
No. A raw `IO` is accepted, but it disables retries. The library can't determine whether the descriptor is a file or a pipe, and pipes cannot be rewound.

**5. What do the two parts of this code print?**

```ruby
page = anthropic.messages.batches.list(limit: 20)
puts(page.data[0].id)

loop do
  page.data&.each { |batch| puts(batch.id) }
  break unless page.next_page?
  page = page.next_page
end
```

The first `puts` prints the ID of the first message batch, because a page keeps its items in `page.data`. The loop then prints the ID of every batch on each page, fetching the next page until `next_page?` is false.